Workspace notes are the part of Claude Tag's memory that reaches across a Slack workspace. Claude can save them from a public channel, for things such as organization-wide conventions, and it reads them in every channel in the workspace. Private channels have read-only access: Claude reads the workspace notes there but can't add to them. Whatever Claude saves while working in a private channel goes into that channel's own notes.